Compare three edits to a cached Claude agent request. Renaming a tool parameter discards everything stored: tool definitions, system prompt and conversation. Setting a different `tool_choice` discards the cached message blocks and keeps the other two. Attaching a screenshot, or taking one out, has that same narrower effect wherever in the prompt the image sits. The difference follows from the prompt caching hierarchy, in which `tools` comes first, `system` second and `messages` last, and invalidation at a level carries to all that follow.